Having already written a parser for the labels on claude.ai chats, a construction company's developer wonders whether desktop Cowork sessions need a second one, and which call returns the labels.

One parser is enough. In the Compliance API, available to Claude Enterprise organizations, local sessions are those that run on users' machines, and all three local session endpoints (list, retrieve, and messages) return a `tags` object in the same format as a chat's `tags` object:

```json
"tags": {
  "cost_code": "CC-4410"
}
```

On the messages endpoint, the object sits inside the `session` envelope.

The failure mode needs its own handling. When the API can't read the tags of one session, it doesn't skip that session: the whole request returns a 503 error. The developer should retry the request with backoff, waiting between attempts, rather than marking the import as failed on the first 503.